**Offering users the current Salesforce plugin in Claude Desktop**

Users leaving the Salesforce beta need the new Salesforce plugin, so the marketplace entry that supplies it has to carry the current values. Those point at the GitHub repository `salesforce/salesforce-skills`, with source `github`. Admins who work in the Enterprise Admin Console find the entry in **Organization settings**, on the **Plugins** page under **Desktop 3P**, in **Plugin marketplaces**; admins using MDM or a bootstrap server edit this line of their entry:

```json
"ref": "claude-prod-ga"
```

In the console, the matching field is **Ref**, and its value is `claude-prod-ga`.